The reason initialization kept failing at a car wash chain turns out to be simple: the developer had saved a different secret in the installation credential's place. Their instinct is to kill that secret at once.

With a Claude Enterprise MCP tunnel, an API key or token stored by mistake as the setup token stays valid, and the handling depends on what it is:

- **A connect token that an install uses:** replace the connect token instead of revoking it.
- **Any other API key or token:** revoking it cuts off its other uses, so check for those first, then have it revoked.
- **A setup token that belongs to another tunnel:** look for it on that tunnel's page.

On Helm, recording which credential the old `tunnel-setup` Secret held before deleting it makes this follow-up possible. Research preview tunnels need release 3.0.0 or later.